# Worked example: what Claude Code enforces from a broken MCP and model policy

An administrator deploys this `managed-settings.json`, using strings and a number where Claude Code expects other values:

```json
{
  "allowedMcpServers": "all",
  "deniedMcpServers": "none",
  "availableModels": "all",
  "availableModelsMatch": 1,
  "deniedModels": "none"
}
```

Start with MCP. The invalid `allowedMcpServers` is enforced as an empty allowlist, so servers added by users aren't admitted until it is fixed. Anything delivered through `managedMcpServers` keeps loading, and `managed-mcp.json` servers follow the rules for servers that skip the allowlist check. `deniedMcpServers` is dropped with a warning, because a deny-all reading would block servers the policy never named.

Models split the same way. `availableModels` becomes an empty allowlist that leaves only the Default model, and `availableModelsMatch` reads as `exact`. `deniedModels` is dropped with a warning and blocks no models for now.

Suppose the administrator rewrites the four lists and leaves one bad entry in each. Claude Code strips the invalid entry from each MCP list, strips a non-string entry from each model list, and enforces what remains.

Other keys contain damage similarly. On Claude Code v2.1.282 or later, an invalid `enabledPlugins` entry is dropped with a warning while the others stay enforced; the value is dropped whole, with a warning, if it isn't a map of plugin IDs or has no valid entry. One invalid value in a `sandbox` block doesn't discard the block on v2.1.283 or later, whereas earlier versions drop every field except `credentials` when a value outside `credentials` is invalid. Within `sandbox.credentials`, a recoverable invalid entry is degraded to `mode: "deny"` with a warning, an unrecoverable one is stripped, and valid entries remain enforced.